**Claude Console and Claude Enterprise compared: compliance-arrangement settings in the Compliance API**

Some of the settings returned by the Claude Compliance API endpoint `GET /v1/compliance/organizations/{organization_id}/settings` report a compliance arrangement with Anthropic. Which of them appear depends partly on whether the organization is a Claude Console organization or a Claude Enterprise organization.

| Setting | When it is reported |
|---|---|
| HIPAA compliance | Always included |
| Access Transparency | Always included |
| API zero data retention | Claude Console organizations |
| Claude Code zero data retention | Claude Enterprise organizations |
| Customer-managed encryption keys (CMEK) | Claude Enterprise organizations |
| US-only inference | Claude Enterprise organizations |
| HIPAA configuration for Claude Code and Cowork | Claude Enterprise organizations |
| Unified HIPAA configuration (`hipaa_full_configuration_enabled`) | Claude Enterprise organizations |

The two kinds of organization share the first two rows, since HIPAA compliance and Access Transparency are in every response. They part ways on zero data retention: the API version of that setting is reported for Claude Console organizations, and the Claude Code version is reported for Claude Enterprise organizations.

HIPAA shows up in three rows. The HIPAA compliance setting is always present, whereas the HIPAA configuration for Claude Code and Cowork and the unified HIPAA configuration are reported for Claude Enterprise organizations.

One rule covers the whole table. Every one of these settings says whether the arrangement is in place at the organization level. A retention setting made on an individual workspace is not reflected in the value.